**Opus 5 rejects disabled thinking, but only on some requests**

*On Claude Opus 5 via the Ruby SDK, `thinking: { type: "disabled" }` works for most of my calls. The ones where I crank effort to `max` come back with a 400. Bug?*

That is the expected behavior. Claude Opus 5 accepts disabled thinking only when effort, set through `output_config.effort`, is `high` or lower. Combining `{ type: "disabled" }` with `xhigh` or `max` returns a 400 from the Claude API.

For the failing calls, pick one of two fixes. To keep thinking off, bring effort down to `high` or below. To keep `xhigh` or `max`, stop disabling thinking: omit `thinking:` or send `{ type: "adaptive" }`, which are equivalent on Opus 5.